Meridian Connector for Xero is a listing in the Claude plugin marketplace, found under claude.com/marketplace/plugins. It is aimed at accounting teams and lets them delegate client accounting and production work to Meridian Starter from either Claude or Cowork. The listing says that handing off this work frees up the accounting team's time, and it offers an "Add to Claude" link.